**Can I just talk to Claude on my phone instead of typing everything out?**

I write long prompts, and thumbing them into a phone keyboard is slow. Is there a way to say them out loud?

**Answer:** Yes. The feature you want is dictation, which lets you speak your prompts instead of typing them in Claude for iOS or Claude for Android. Start a new chat, tap the microphone icon on the right side of the chat input field, say your prompt, and tap the arrow icon to send it. Your words appear as text in the chat, and Claude answers in text. Dictation is open to all Claude users on the Free, Pro, Max, Ultra, Team, and Enterprise plans, with support for languages other than English in beta.